Ingrid, a technical writer at a payroll software company, is drafting an internal guide to a customer interview connector her team uses with Claude. She needs the exact names of the tools that carry the product's own prefix.

The connector is Perspective AI, which lets Claude design, launch and analyze AI-moderated customer interviews. Its Claude marketplace listing shows nine tools that begin with `perspective_`:

```
perspective_await_job
perspective_create
perspective_get
perspective_get_conversation
perspective_get_conversations
perspective_get_embed_options
perspective_get_preview_link
perspective_get_stats
perspective_import_conversation
```

Two of the names differ by a single letter, so Ingrid should copy them with care: `perspective_get_conversation` is singular and `perspective_get_conversations` is plural, and they are separate entries. The listing also includes tools with other prefixes, such as `automation_` and `conversations_`, so these nine are only part of the full set.